**Claude wouldn't overwrite a Word file, but that file's label isn't even on our blocked list. Bug?**

That's intended. On Claude Enterprise plans, when Microsoft Purview sensitivity label blocking is set up for the Microsoft 365 connector, replacing a file's content follows a stricter rule: the connector refuses whenever Microsoft reports any label on the file, blocked or not.

For other reads and changes, the connector refuses a file or email in two cases. One is when it carries a label that an Owner or Primary Owner chose to block. The other is when the connector can't determine what the label is. These rules apply to people connecting with a work or school account from the connected Microsoft Entra tenant.